# Questions and answers: which Claude Desktop version does each simulator feature need?

The iOS Simulator pane in Claude Code Desktop is in public beta on macOS. Its baseline is Claude Desktop v1.24012.0 or later, macOS 15 or later, and Xcode with the iOS platform installed. Some features need a newer build.

**Can Claude test my iOS app from Projects on the baseline version?**
No. That takes v19.28495.0 or later, on top of the pane's other requirements. Team and Enterprise users also need Remote Control turned on for their organization.

**Why is Remote Control involved?**
A project's work happens in the cloud by default, while the simulator runs on your Mac. Remote Control lets Claude work on the Mac instead, which is where the app can be tested.

**From which version can I point at a button or label on the screen?**
**Select element** requires v18.58791.0 or later. Click it in the controls under the device, or in the **More actions** menu when the pane is too narrow for the button. Then click the element and choose **Add to chat** in the card that opens. A second click on **Select element** restores tapping and swiping.

**What does Claude get from a selected element?**
Once you send the message, Claude receives details of every element you added, for example a picture of it plus its accessibility label and value.

**Which version can switch iOS services off?**
With v19.28495.0 or later, Claude Code Desktop can save memory by turning off unused services, such as iCloud and push notifications, when it boots an iPhone or iPad simulator. Most turn on automatically when an installed app needs them.